# Decision guide: choosing a policy for MCP tools and custom tools

In Claude Managed Agents (beta), every tool has a `permission_policy` of `always_allow`, `always_ask` or `auto`. The policy determines whether the server lets a call through, holds it for your approval, or evaluates it. Ask these questions for each MCP tool (one supplied by an MCP server) and each custom tool (one your application runs).

**1. Can the tool move money?** Payments, withdrawals, transfers and payouts all belong here. Choose `always_ask` so that a person approves every call. Neither `always_allow` nor `auto` is suitable. For a custom tool, your application should also hold off running the call until that approval exists.

**2. Does it make changes outside the sandbox that you cannot undo?** Choose `always_ask`.

**3. Should relayed end-user text, or text in a tool result, be insufficient to trigger it?** Choose `always_ask` here too.

**4. None of the above?** Choose `auto`, the recommendation for most tools.

Where to set the policy depends on the kind of tool:

| Kind | What to configure |
| --- | --- |
| MCP tool that only reads | `auto` on that tool in the toolset's `configs` |
| MCP tool that changes data | `auto` in `configs`, or `always_ask` if outside changes are irreversible |
| The MCP toolset as a whole | `always_ask` in `default_config` |
| Custom tool | `auto` or `always_ask`, replacing the default |

Setting `always_ask` in `default_config` covers tools you have not reviewed. A tool that the MCP server adds later, or any tool lacking its own policy, still waits for approval.

Custom tools need an explicit choice because their default is `always_allow`, which hands each call to your application unchecked. Since your code executes them, it should look at the outcome of each call and run only those that are allowed.